The setup file for Enterprise Frontier Safeguards (EFS, beta) on Claude Models on Google Cloud (Anthropic managed) comes from the Claude Console and is run by a cloud admin. It creates the Google Cloud Storage bucket and a key, and it gives Anthropic access. The file doesn't finish the job. An Organization Admin then works in the Claude Console to connect the bucket, turn on EFS for each workspace and attach any key. Your own reviewers review Safety Cases.